**Retiring a home-made token table**

For months, a property-management app has kept a database table of landlords' third-party tokens. Its backend looks up a token and ships it along with each agent request. When a landlord asks why a maintenance job was booked, the logs don't show whose account the agent used.

Claude Managed Agents (beta, header `managed-agents-2026-04-01`) covers this with vaults and credentials, a pair of authentication primitives. A credential holds the authentication details for a third-party service, and a vault collects the credentials of one end user. The developer registers each landlord's credentials a single time, then refers to them by ID when creating a session. The app no longer has to operate its own secret store or send tokens with every call, and it can tell which end user the agent acted for.